Marisol runs a small bakery and asks Claude to write product blurbs for her online shop. Her prompt is one line long, and the blurbs come back uneven: one is a single sentence, the next is three paragraphs about the history of rye.

What Marisol needs is the prompting technique of being specific, one of the most effective ways to improve results from Claude. A one-line request leaves every choice to the model's interpretation. A specific prompt supplies clear guidelines or steps that direct Claude toward the output she has in mind, and that clearer target improves both the consistency and the quality of the answers.

```
Write a product blurb for our seeded rye loaf.

Guidelines:
1. Keep it under 60 words
2. Mention the crust and the crumb
3. Use a warm, plain tone
```